**Q: My understanding is that Pinegap is only meant for hedge funds screening for new ideas. Is that right?**

That is narrower than what Pinegap's listing in the Claude marketplace claims. The listing for this AI-powered equity research platform names three kinds of firm: hedge funds, mutual funds and RIAs. Within those firms, it says Pinegap helps power the day-to-day fundamental research workflows of buy-side equity analysts and portfolio managers. Idea generation is only the start of the range it describes, which runs "from idea generation and ramping up on new companies to ongoing maintenance research."